A Helm-installed MCP tunnel client in Claude Enterprise that never connects is diagnosed from inside its pod. Choose a pod whose status is `Running` but which has not become Ready, and execute the client binary in the `tunnel-client` container with its config file. The output shows which check fails, and that check is what you fix. The subcommand for this is `doctor`:

```bash
kubectl -n mcp-tunnel exec <pod> -c tunnel-client -- \
  /tunnel-client doctor --config /etc/tunnel-client/config/tunnel-client-config.yaml
```